**Okay, the Slack plugin from knowledge-work-plugins is connected. Do I need special commands, or what do I type?**

Ordinary sentences work, because you interact with Slack through your AI assistant in natural language. The plugin's README offers five examples:

- Searching messages: "Search for messages about the product launch in the last week"
- Sending a message: "Send a message to #general channel saying the deployment is complete"
- Finding a user: "Who is the user with email john@example.com?"
- Opening a thread: "Show me the conversation thread from that message"
- Creating a canvas: "Create a canvas document with our meeting notes"